**Q: My Linked billing app isn't finished. Do I have to wait until I publish it to see the DNS record that Claude needs?**

You can get it now. The app's page in the Claude Console has a checklist, and its **Prove your domain** step lets you set the homepage and obtain the DNS record ahead of publishing. Doing this early is worthwhile because a DNS change can take up to 48 hours to take effect, and publishing can ask for the record as proof that you control the app's domain. Count back well before the date when customers need to link. Linked billing is part of Claude Platform OAuth, which is in beta, so its behavior can change.